Access Transparency handles the two AWS routes to Claude in opposite ways. Claude Platform on AWS is covered: human access to content by Anthropic personnel generates `anthropic_access` events, and those events are found in the Compliance API, not in AWS CloudTrail. Amazon Bedrock is not covered. It is a partner-operated platform, and customers there refer to that platform's own transparency controls.